Marta manages leases for a small block of shops, and a tenant has sent back a renewal as a PDF. She wants the pages in front of her, laid out as the tenant sees them, while she works with Claude. A block of pulled-out text would not do.

The PDF Viewer plugin, in Anthropic's GitHub repository anthropics/knowledge-work-plugins, has a command for this. `/pdf-viewer:open`, defined in `pdf-viewer/commands/open.md`, displays a PDF in a live interactive viewer. It is meant for cases where the user wants to see a document, not just extract its text.

The command takes an optional argument, `[path-or-url]`, so Marta can type the file's location after it:

```
/pdf-viewer:open tenant-renewal.pdf
```

A web address for a PDF can go in the same position, and the command also works with the argument left off.